The summary table in Anthropic's legal adoption roadmap pairs actions with expected results for each phase of a Claude rollout. Foundation calls for a security and privilege review, identifying 2–3 champion teams, installing pre-built plugins and connecting 1–2 core systems, with first "this saved me an hour" moments expected. Pilot includes demoing wins to adjacent practice groups and brings measurable time savings and pull from other teams. Scale includes encoding pilot learnings as firm-wide skills and onboarding the next wave of users; skills get shared across practice areas and "how do I do this" support tickets decline.